**`meeting_audio_interface.h` (Zoom Windows Meeting SDK)**

`meeting_audio_interface.h` is the header that declares the audio interfaces of the Zoom Windows Meeting SDK. Its full path is `SDK/x64/h/meeting_service_components/meeting_audio_interface.h`. According to the architecture guide in the partner-built Zoom plugin, it defines two interfaces: `IMeetingAudioCtrlEvent`, the event listener interface that an app implements to receive audio callbacks, and `IMeetingAudioController`, the controller interface whose methods perform audio actions. The guide shows them in excerpt:

```cpp
class IMeetingAudioCtrlEvent {
public:
    virtual void onUserAudioStatusChange(IList<IUserAudioStatus*>* lstAudioStatusChange) = 0;
    // ... more callback methods
};

class IMeetingAudioController {
public:
    virtual SDKError SetEvent(IMeetingAudioCtrlEvent* pEvent) = 0;
    // ... more control methods
};
```